# Four Kubernetes observations that have a known explanation

Operators of self-hosted Claude Managed Agents on Kubernetes sometimes see behavior around an upgrade that looks like a fault. The first three cases below apply when the servers are autoscaled and were stopped for an upgrade, a rollback, or a restore.

## No servers after `helm upgrade`

The server's usual `helm upgrade` command leaves stopped, autoscaled servers at zero replicas. Starting them takes two consecutive runs, and the first one adds these options:

```bash
--set server.autoscaling.enabled=false --set server.replicas=2
```

Should this first run fail, the retry must include the same options.

## Two servers become one

Once the servers are ready, the second run omits both options, which switches autoscaling on again. A short drop to a single server follows, and it's expected.

## Helm reports a conflict

Helm can report a conflict during these runs. A separate documented fix for `.spec.replicas` conflicts covers that situation.

## A session is absent from the dispatcher log

This case concerns upgrades from release 0.16.0 or earlier, which can permanently delete the `/workspace` volumes of sessions that were deleted or lost in a restore. The dispatcher, which manages an environment's sandboxes, reveals such sessions in log lines that contain both "could not check the claim's session" and "403 Forbidden". The session follows `session_id` on each line. These lines are written on a 5-minute cycle, so a session that's missing from one look at the log can turn up later. Wait, read the log again, and copy the files you need with your own Kubernetes tools while the old release is still running.